An IT administrator at a design agency, Leila, gets two tickets after a Claude Code update. One developer asks why the terminal now wants confirmation before enabling remote access to sessions. Another says that remote access has switched off on his machine.

Both tickets trace to changes to Remote Control in Claude Code 2.1.339. First, Remote Control now asks in the terminal before it turns on by default. As an admin, Leila can still turn it on with `remoteControlAtStartup`, set in MDM (device management) or in `managed-settings.json`.

Second, the release changed how the `disableRemoteControl` setting is read. To get Remote Control back where it is now off, the second developer should remove this entry from his settings files:

```
disableRemoteControl: true
```